Idempotent resume, in a Claude app eval runner, means that restarting an interrupted run skips exactly the work already written to disk. Its key is the pair (case, rep), where case is the test input and rep is the repetition of that input. Keying resume this way also prevents a duplicate row for one rep in which the score came from one model call and the transcript from another.